# True or false? Five claims about Claude's Files API in Ruby

Each claim concerns the Anthropic Ruby SDK, where `client` stands for an SDK client and `client.files` gives access to the Files API.

**"Requests still have to send `files-api-2025-04-14`."** False. That value is the beta header from the Files API's beta period. The feature has left beta, and current code calls `client.files` without it.

**"Any release of the Ruby SDK supports the header-free calls."** False. The minimum is version 1.64.0, so an older installation has to be upgraded first.

**"Handing `upload` a file name sends that file."** False. A plain `String` is treated as the contents to upload and is never opened as a path. The call below leaves the PDF on disk untouched and uploads the characters of its name:

```ruby
client.files.upload(file: "report.pdf")
```

**"A file that Claude generated can be saved in a single line."** True, with one caution. Calling `read` on the result of `download` gives the file's contents, and `File.binwrite` stores them:

```ruby
File.binwrite(path, client.files.download(file_id).read)
```

The caution concerns `path`. Your application should decide that value itself and should not reuse the name that the file carries.

**"`client.files` can only upload and download."** False. Three more methods are available: `list`, `retrieve_metadata` and `delete`. The `list` method can be used together with `auto_paging_each`.